A new hire at a podcast-advertising marketplace spent two years on Amazon Bedrock and is now asked to wire up Claude Platform on AWS in Python. She wonders which habits to drop.

Bedrock is partner-operated, while Claude Platform on AWS is operated by Anthropic, and three practical differences follow. The region is mandatory: `AnthropicBedrock` falls back to `us-east-1`, but `AnthropicAWS` has no fallback. Model IDs are bare, so write `claude-opus-5-6` with no `anthropic.` prefix. Bedrock's feature-availability restrictions don't apply either, because the API surface matches first-party with same-day parity, apart from per-feature exceptions.

```python
from anthropic import AnthropicAWS

client = AnthropicAWS()  # needs AWS_REGION and ANTHROPIC_AWS_WORKSPACE_ID
client.messages.create(
    model="claude-opus-5-6",
    max_tokens=1024,
    messages=[{"role": "user", "content": "Hello"}],
)
```